**Comparing the Cloudglue plugin's tools by name**

The Cloudglue plugin for Claude, made by Aviary Inc. and listed in the Claude marketplace, works with video collections through Cloudglue's video understanding platform. It provides ten tools. Sorting them by the verb that begins each name shows where the set has pairs and where it has single tools.

| Leading verb | Tools | Count |
|---|---|---|
| list | `list_collections`, `list_videos` | 2 |
| search | `search_video_moments`, `search_video_summaries` | 2 |
| segment | `segment_video_camera_shots`, `segment_video_chapters` | 2 |
| describe | `describe_video` | 1 |
| extract | `extract_video_entities` | 1 |
| get | `get_video_metadata` | 1 |
| retrieve | `retrieve_summaries` | 1 |

Three verbs appear twice and four appear once, which accounts for all ten tools.

The search pair consists of `search_video_moments` and `search_video_summaries`: one name refers to moments and the other to summaries. The segmentation pair consists of `segment_video_camera_shots` and `segment_video_chapters`: one name refers to camera shots and the other to chapters.

Two names are easy to confuse because both end in "summaries." `search_video_summaries` is one of the plugin's two search tools, while `retrieve_summaries` is a separate tool whose name does not contain the word "video." The tool `list_collections` also lacks that word, and `list_videos` is the only name that uses the plural "videos."